Appending only a follow-up note after Claude calls a tool leaves a gap: the request that goes out next contains your note but not Claude's tool-calling message or the tool's result. The beta tool runner in the Claude SDKs, which usually adds both automatically, stops doing so for any iteration in which your loop body modifies its messages. Include the assistant message and a tool result in your changes whenever that turn should stay in the conversation. Responsibility for a valid conversation comes with taking over message history.